**Naming a file versus inlining its contents**

Two situations involve local files in `ant`, the Claude API's CLI. Uploading with `ant files upload --file ./report.pdf` passes a plain path, since `--file` already expects one. Placing a file's text or bytes inside a request field calls for a quoted path prefixed with `@`, known as an `@file` reference. It works in structured flag values and in stdin documents, like this one for a beta agent:

```bash
ant beta:agents create \
  --name "Researcher" --model '{id: claude-opus-5-6}' <<'YAML'
system: "@./prompts/researcher.txt"
YAML
```